Darnell maintains a support-automation service and wants a log line at the moment each agent run begins, with details about that run. So far he prints a timestamp just before calling the agent, which tells him nothing about the session itself.

The Claude Agent SDK (TypeScript and Python) already marks this moment. At the start of a session, Claude receives the prompt along with the system prompt, the tool definitions and the conversation history. The SDK then yields a `SystemMessage` with subtype `"init"`, which contains the session metadata. Darnell can watch the message stream for that type and subtype and write his log entry from it. He should match on the subtype instead of assuming it is the first message: when a `SessionStart` or `Setup` hook runs during session startup, its hook lifecycle messages arrive before the `init` message.